**Code review: a `desktop` block change for the Claude apps gateway**

This pull request edits the Claude Desktop settings in `gateway.yaml`. The `match: {}` policy is the catch-all base, and the second is a role policy for one IdP group.

```yaml
managed:
  policies:
    - match: { groups: [eng-contractors] }
      desktop:
        disable_auto_updates: true
        userPluginUploadsEnabled: false
        banner: { text: "Contractor build" }
    - match: {}
      desktop:
        banner: { enabled: true, text: "Internal build" }
```

**Blocking: `disable_auto_updates`.** The key is `disableAutoUpdates`. On Claude Code v2.1.295 or later, most keys from a newer Claude Desktop release pass without a gateway upgrade, and from v2.1.321 most new sub-keys do too. A likely typo doesn't pass: boot fails with a suggested name. A new choice in a known key's fixed list of values also fails. Had this name been real in a newer Claude Desktop release, upgrading the gateway to the latest release would be the fix. Here, rename it and test the policy before deploying.

**Blocking: `banner`.** Unset keys come from the base, but arrays and nested objects are replaced whole. Contractors get your `text` and lose the base's `enabled`, just as they would lose a base `banner.backgroundColor`. Repeat the fields you need.

**Question: `userPluginUploadsEnabled`.** Like `userPluginMarketplacesEnabled`, it needs v2.1.260 or later on the server and Claude Desktop 1.37937.0 or later on members' machines. Are both in place?

**On your planned follow-up.** You mentioned adding the model list to `desktop`. The gateway computes the model list, the inference connection and the OTLP relay, and it fails at boot if they appear there. Use `models`, `upstreams` and `telemetry.forward_to`. Legacy aliases and values that Claude Desktop would reject or silently drop, such as empty ones, fail as well.